# Briefing: Status, Request and Error Events in the Zoom Captions Listener

**Subject.** The Zoom plugin in `anthropics/knowledge-work-plugins` has a captions example for the Windows Meeting SDK. Its `ClosedCaptionControllerEventListener` class handles several events that carry no caption text, and it responds to those described here by logging them.

**Transcription state.** Live transcription (automatic speech-to-text) reports its state to `onLiveTranscriptionStatus`, whose switch covers four `SDKLiveTranscriptionStatus` values.

| Value | Printed after "Live transcription: " |
|---|---|
| `SDK_LiveTranscription_Status_Stop` | STOPPED |
| `SDK_LiveTranscription_Status_Start` | STARTED |
| `SDK_LiveTranscription_Status_User_Sub` | USER SUBSCRIBED |
| `SDK_LiveTranscription_Status_Connecting` | CONNECTING |

**Requests for a transcript.** The host receives `onRequestForLiveTranscriptReceived(unsigned int requester_id, bool bAnonymous)` when someone asks for transcription. The log line names the requester by ID, unless `bAnonymous` is true, in which case "(anonymous)" is printed in its place.

**Requests to start captions.** `onStartCaptionsRequestReceived` is given an `ICCRequestHandler* handler`. A comment marks this method as the spot where a host can approve or deny the request. The example does neither and records only that a request came in.

**Errors and languages.** On a translation error, `onLiveTranscriptionMsgError` prints "Transcription error occurred". It then writes the names of the spoken language and the target transcript language to `std::wcout`, calling `GetLanguageName()` on each `ILiveTranscriptionLanguage*` argument that is not null. When the spoken language changes, `onSpokenLanguageChanged` logs the new name with that same method.